The Content Mapping Reference of the pitch-deck skill (Pitch Agent plugin, Anthropic's anthropics/financial-services repository) sets four verification questions for a market sizing/TAM (total addressable market) slide. All source figures should match the original documents. The consensus should be calculated correctly, not just copied from one source. Projection years should be consistent across all figures. Projections based on a CAGR, the compound annual growth rate, should match when manually verified with the CAGR formula.